A technical writer drafts long prompts in Claude Code and wants to choose which key starts a new line. She also has a script that draws her status line, and it has no way to show the extra folders she has brought into the session.

Both needs were met in Claude Code 2.1.47. For the first, the release added the `chat:newline` keybinding action, which makes multi-line input configurable (anthropics/claude-code#26075).

For the second, it added `added_dirs` to the `workspace` section of the statusline JSON (anthropics/claude-code#26096). That entry exposes the directories added with the `/add-dir` command to external scripts. After she runs `/add-dir` on a docs folder, her script can read `added_dirs` under `workspace` and display that folder.